**Subagent delegation in Agent Skills**

Subagent delegation is an optional, advanced Agent Skills pattern that only some clients support. Instead of injecting a skill's instructions into the main conversation, the client runs the skill in a separate subagent session. The subagent receives the skill instructions, performs the task, and returns a summary of its work to the main conversation. The pattern is useful when a skill's workflow is complex enough to benefit from a dedicated, focused session.